**Actions that run without asking**

Some work in Claude for Government's Chat and Cowork proceeds with no confirmation from the user by default. Fetching a web page is one case; the control there is a check against the **Allowed network hosts** egress allowlist. Running a shell command is another, although Chat asks every time on Claude Desktop versions before 2.110.0. Commands can skip the prompt because of where they execute, which is Claude Desktop's sandbox virtual machine.